**Q: Can an MCP Inspector load test actually fail CI when a tool gets slow, or does it only print numbers?**

It can fail CI once you set a limit. A completed `--load` run in the MCP Inspector CLI exits `0` whatever its error rate unless a threshold or baseline is set. The threshold flags are `--load-max-error-rate`, `--load-max-p50`, `--load-max-p95`, `--load-max-p99` and `--load-min-throughput`. When the run breaches one, the CLI prints the summary and then exits `10`.

```bash
mcp-inspector --cli <server> --method tools/call --tool-name get_weather --load --load-requests 200 --load-max-p99 500
```

Here `<server>` is your stdio command, URL, or `--config`/`--server` flags. To compare against an earlier run instead, use `--load-baseline` with `--load-max-regression`, which exits `10` for a run worse than a saved one.